**Q: My RAG agent in LlamaIndex feels like a black box. It gives me an answer about my documents, and I honestly have no idea which index it looked at or what it asked. Is there any way to watch it work?**

Create the agent with `verbose=True`. In the Claude Cookbook's LlamaIndex ReAct agent tutorial (Python, March 2, 2024, using Claude Opus 5.5), the agent built this way prints a trace for each query over its QueryEngine tools:

```python
agent = ReActAgent.from_tools(
    query_engine_tools,
    llm=llm,
    verbose=True,
)
```

`query_engine_tools` is the list of RAG tools and `llm` is the Anthropic model object. The printed steps are Thought (the agent's reasoning), Action (the tool name, such as `lyft_10k`), Action Input (what goes to the tool) and Observation (what the tool returns). A final Thought and an Answer close the trace.